Hand-written middleware in a chess-coaching product stamps each outgoing call with the club that bought the lesson. The Go and PHP services both carry a copy, and both call Claude Models on Google Cloud (Google managed).

The middleware can go. On this platform a user profile ID, which attributes a request to an end customer, rides in the `anthropic-user-profile-id` header. The latest version of the platform's SDK client sends that header when the ID is passed in its user profile argument. The client is created with:

| Language | Name |
|---|---|
| Default name | `AnthropicVertex` |
| Go | `vertex.WithGoogleAuth()` |
| PHP | `Anthropic\Vertex\Client` |
| C# | `AnthropicVertexClient` |
| Java | `VertexBackend` |
| Ruby | `Anthropic::VertexClient` |
| Rust | `vertex::Client` |

The team should upgrade both services to the latest SDK version and confirm that each Google Cloud project sending IDs is linked to the organization that creates the profiles.